The `upstream.allowed_ips` setting overrides the built-in address list of the MCP tunnel proxy on Claude Platform (research preview). While it is unset, the proxy dials the RFC1918 private ranges `10.0.0.0/8`, `172.16.0.0/12` and `192.168.0.0/16`. Once it is set, its entries replace that default and do not extend it. Any private range that hosts one of your other upstream MCP servers has to be written into the list explicitly.